A research manager at a biotech startup cannot find a Cowork session in the project where she last saw it. She asks the company's Claude administrator whether it was moved somewhere else or simply taken out.

The administrator can check the Compliance API, whose activity feed records `cowork_session_updated` when a Cowork session is updated:

```
GET /v1/compliance/activities?activity_types[]=cowork_session_updated
```

In the results, `cowork_session_id` is the session's tagged ID, in the form "sess_01HX...". The optional `claude_project_id`, shaped like "claude_proj_01HX...", is the project the session was moved to, if any. That field is absent when the session was removed from its project. So the administrator finds the records for this session: a project ID points to the destination of a move, while a removal leaves no project ID on the record. The `actor` field shows who made the update.